A variant like `v1` still gets described in the claude-api skill's eval report when its directory contains no structured summary file. In that situation the report builder takes the first line of the variant's `change.md` instead. Because of this fallback, a developer evaluating a changed Claude app is free to skip `summary.json`, whereas `results.jsonl` and the `traces/<id>_rep<k>.json` transcripts remain required in every variant.